`prompts.py`, in the classification evaluation of Anthropic's claude-cookbooks repository, supplies the 3 prompts that Promptfoo loads. They are the same prompts used in the tutorial notebook `guide.ipynb`. The functions are identical to the notebook's with one difference: instead of calling the Claude API, each one just returns the prompt. Promptfoo then handles the orchestration of calling the API and storing the results.